**Q: Interrupted a Claude Managed Agents session with a workflow run open. There are still tool calls pending on my side. Can I just ignore them?**

No, answer each one. After a `user.interrupt` in Claude Managed Agents (beta), a tool call from one of the workflow run's threads might still be waiting on your client. How you cancel it depends on the kind of call. A call that asks for confirmation is cancelled by denying it. An allowed custom tool call is cancelled by sending a result with `is_error` set to `true` and text in `content` that says why, for example that the user cancelled the work.